**Counting who finished, started or dropped a course**

The head of engineering asks Luis for a completion rate on a Claude Academy course. His first draft counts everything that is not "just signed up" as done, which inflates the figure.

The Claude API's List Academy Enrollments endpoint, `GET /v1/organizations/academy/enrollments`, reports how far each member got in `status.type`. The value `enrolled` means the member has enrolled, `in_progress` means they have started a lesson, `completed` means they have completed the course, and `withdrawn` means they have withdrawn from it. A type that the code does not recognize should be treated as not completed, so Luis tests for one value in Python:

```python
done = enrollment["status"]["type"] == "completed"
```

Calls use an Admin API key with the `read:academy` scope. Availability is limited to Claude Enterprise organizations, and Claude Platform (Claude Console) organizations and those with HIPAA readiness enabled are not supported.